**Q: My MCP server looks up the header by the exact string "Mcp-Method". That's the spelling in the spec, so clients have to match the capitalization, don't they?**

They don't, and an exact-case lookup is non-compliant. SEP-2243, the Model Context Protocol (MCP) proposal created on 2026-02-04 for the Streamable HTTP transport, follows RFC 9110, where header names (RFC 9110 calls them "field names") are case-insensitive. MCP clients and servers MUST compare header names case-insensitively.

In practice, your server should recognize `Mcp-Method`, `mcp-method` and `MCP-METHOD` as one and the same header, and the same holds for `Mcp-Name`. This rule is about header names. SEP-2243 has reached Final status and is not updated, so the current MCP specification covers any later changes.